**From decent results to much better ones**

Someone who types "reformat the report.pdf in markdown" to Claude gets a reasonable outcome, because most tasks can be requested in plain words. The gap appears in edge cases and best practices, which well-tested, purpose-built instructions cover. Closing that gap is the reason a Model Context Protocol (MCP) server defines prompts, its reusable instruction templates for specific tasks.